A warehouse assistant on Claude Haiku 4.5 must always look up stock levels, so its requests compel the model to call the lookup tool. After the developer gives the model a token allowance for reasoning, those requests start failing. In a test without the compulsion, no reasoning shows up between successive lookups.

Both symptoms follow from extended thinking, the deprecated Messages API setting that combines `thinking.type: "enabled"` with `budget_tokens`. It places two limits on tool use. First, a forced tool call returns an error while extended thinking is on. Second, thinking between tool calls requires a beta.

Each request therefore has to give up one thing: it either stops forcing the tool call or leaves out the thinking budget. If reasoning between lookups matters, the developer needs that beta.